**The `id` field in `managedProjects`**

`id` is one of the fields of an entry in `managedProjects`, the key through which Claude Desktop on third-party platforms (3P), version 20.10192.0 or later, gives every user a copy of an administrator-prepared project. If a user deletes their copy, that project doesn't come back for that user. An entry with a new `id`, however, makes a new project, and it does so for everyone, not only for the user who deleted the earlier one.